The `reconciliation` skill in Anthropic's finance plugin (anthropics/knowledge-work-plugins) sorts reconciling items, the items that account for a gap between two balances, into three categories. Category 1, Timing Differences, holds items that exist because of normal processing timing and will clear without action. Category 2, Adjustments Required, holds items that need a journal entry to correct. Category 3, Requires Investigation, holds items that cannot be immediately explained.